Readers of a final proof need to tell a settled theorem from an ambition that was not reached. If a run proved one goal, raised it, and then failed on the raised one, `proof.md` leads with the proved goal, argued completely from the files the claims ledger points to, or from the certifying verify query files when the ledger points to cut-off `.partial.md` notes. Next comes the raised goal, marked as attempted, with its partial progress, and the Status section distinguishes the two. The judge in `/math-proof:siege` (math-proof plugin) follows this layout under the DRAFT BRIEF.